**Q: My understanding is that Gamma accepted slightly worse output from Claude 3 Haiku in exchange for a lower bill. Correct?**

That is mistaken, going by co-founder Jon Noronha's account in Anthropic's customer story. He said quality at the AI presentation company went up: "In our evaluations, Claude 3 Haiku exceeded our previous LLM on output quality, in spite of being significantly more cost-effective for our business." LLM here means the large language model Gamma had been using. Noronha had gone in hoping only for parity. "I had expected similar quality for lower cost, but Claude 3 Haiku exceeded our expectations," he said. The comparison comes from Gamma's own evaluations.